**Q: Abstract arguments aside, is there a concrete case where MCP elicitation defaults make a tool simpler?**

Yes. The Model Context Protocol proposal SEP-1034 (2025-07-22) uses an email reply tool written in Python. Without elicitation (requesting information on demand), the signature needs list parameters:

```python
def reply_to_email_thread(
    thread_id: str,
    content: str,
    recipient_list: List[str] = [],
    cc_list: List[str] = []
) -> None:
```

An empty list here is ambiguous, because it could mean "no recipients" or "use defaults". With elicitation, only a thread ID and optional content remain:

```python
def reply_to_email_thread(
    thread_id: str,
    content: Optional[str] = ""
) -> None:
```

The tool's code then finds the participants of the original thread and prepares an elicitation request with those people set as the default values.